**Our support tickets now pass through three Claude API calls in a row before they get assigned, and routing feels slower than it did with one call. Did we break something?**

Probably not. What you built is a cascading, or hierarchical, router: a top-level classifier picks a broad category, and further classifiers narrow it down level by level. Each ticket goes through multiple classifiers, and that can increase latency. It is the known drawback of the design. Anthropic's recommendation for this approach is to implement it with Haiku, the fastest model, so check which model your classifiers call. Anthropic's Python ticket-routing example sets it this way:

```python
client = anthropic.Anthropic()
DEFAULT_MODEL = "claude-haiku-5-5"
```

Pass `model=DEFAULT_MODEL` to `client.messages.create()` in each classifier of the cascade.